**Q: Where does Claude for Manufacturing's quote-build skill get setup time for geometry-based estimates, and what happens if we never filled that in?**

The `quote-build` skill reads a `Machine classes` table, found under `### Machining data` in the `## Plant context` block. Its columns are Machine class, Work centers, Cell, Setup hours, Tool change min and Basis. That table is how setup at rung 3, the geometry-derived rung of the skill's hours ladder, is taken from the plant's own figures. If the table is missing, rung 3 setup cannot be taken from the plant, and the skill names that gap. Two outcomes are then possible: the estimator supplies the setup time, or the operation falls to rung 4, the first-principles rung at the bottom of the ladder.